# Which terminal a Claude Code deep link opens

A deep link is a `claude-cli://` URL that starts Claude Code in a new terminal window on the computer where it was clicked. The handler that Claude Code registers with the operating system launches a terminal emulator that it detects. Each platform makes that choice in its own way, so the remedy for a link that opens the wrong terminal depends on the operating system.

On macOS the choice follows recent use. Claude Code remembers the terminal from the most recent interactive session and reuses it, with support for iTerm2, Ghostty, kitty, Alacritty, WezTerm, and Terminal.app. A developer whose links open Terminal.app but who wants Ghostty starts `claude` in Ghostty once, and the next deep link opens there.

Linux relies on configuration. The handler looks at the `$TERMINAL` environment variable first, then at `x-terminal-emulator`, and then at a list of common emulators. Setting `$TERMINAL` to the command name of the preferred emulator corrects a wrong choice.

Windows uses a fixed order: Windows Terminal, then PowerShell, then `cmd.exe`. Because the order cannot be rearranged, a person who sees links open in a PowerShell or `cmd.exe` window and wants Windows Terminal has to install Windows Terminal.

| Platform | What decides the terminal | How to change it |
| - | - | - |
| macOS | Most recent interactive session | Start `claude` once in the preferred terminal |
| Linux | `$TERMINAL` first | Set `$TERMINAL` to the emulator's command name |
| Windows | Fixed order | Install Windows Terminal to have links open in it |